`MIGRATION.md` in the `anthropics/anthropic-sdk-python` repository is the v1 migration guide for the `anthropic` Python SDK, the client library for the Claude API. Its address is `https://github.com/anthropics/anthropic-sdk-python/blob/main/MIGRATION.md`. The guide covers code written in the `httpx` era, before version 1.0 put the SDK on `httpx2`. A second resource addresses the same upgrade in the form of a command: `/claude-api upgrade python`.